`display` set to `"summarized"` in `thinking` is a debugging tool on the Claude API: resend a request with that setting, and the summary of Claude's reasoning helps you find where Claude misread the prompt. A related check answers whether any thinking happened in the first place. For that, scan `content` for `thinking` blocks and read the count in `usage.output_tokens_details.thinking_tokens`.